Lusha Talent Sourcing is a plugin listed in the Claude marketplace on claude.com. Its listing names three things that the plugin helps a user do: find best-fit talent, get verified contact details, and see who may be open to a move. These are claims made by the listing, and the third is worded as a possibility ("may be open"). The marketplace page carries an "Add to Claude" link and lists what the plugin includes, which is one connector and three skills.